The **Custom OIDC** option covers standards-compliant identity providers that have no tile of their own in the Connect workload wizard, the Claude Console flow that sets up Workload Identity Federation for the Claude API. SPIFFE and Okta are two examples. Dedicated tiles exist for GitHub Actions, AWS, Google Cloud, Microsoft Entra ID and Kubernetes. Selecting one of those five prefills the issuer URL pattern and the match fields that the provider's JWTs support.